**How is the Frontier Deployed Engineer Residency laid out from start to finish?**

Anthropic's Frontier Deployed Engineer Residency, the first program in Claude Frontier Academy, runs in three stages. It opens with the intensive, which lasts 4 days and ends in a graded scenario. Next comes the residency itself, 12 weeks spent leading a Claude deployment at the resident's own organization. The last stage is the credential, an assessment based on a final practical. Two badges mark progress along the way: Claude Resident Engineer for those who pass the intensive, and Claude Frontier Deployed Engineer for those who earn it through the final practical.